Reviewing a pull request for a genealogy research assistant, a senior developer notices something uneven. The upgrade deleted most of the fixed "kind" arguments from the Claude Managed Agents (beta) setup code, yet the tool configuration still passes one and the build succeeds. She wonders whether the author missed a spot.

The leftover is valid. The SDK versions for API version `2026-10-21` remove a single-member enum only when the field is required. An optional `type` field keeps its enum. Examples that keep it:

- Java SDK v3: the `type` of `BetaManagedAgentsBashToolConfigParams`
- PHP SDK: the `type` of `Anthropic\Beta\Environments\BetaPackages`
- Ruby SDK v2: the `type` of `Anthropic::Beta::BetaManagedAgentsGlobToolConfigParams`

The test for each line is whether the field was both required and limited to one value. `BetaManagedAgentsTextBlock.Type.TEXT` in Java met both conditions and is gone, so a blanket deletion of everything named `Type` would go too far.